# Timeline: one meeting passing through the Zoom plugin's webhook server

This sequence follows a single meeting through the Express server that the Zoom plugin for Claude (in `anthropics/knowledge-work-plugins`) gives for REST API + Webhooks.

**Lookup.** A caller requests the meeting from the server. The server sends `GET https://api.zoom.us/v2/meetings/{meetingId}` with an `Authorization: Bearer <token>` header and hands back the meeting's `id`, `topic`, `start_time` and `join_url`. At the same moment it stores `String(meeting.id)` in `trackedMeetings`, an in-memory Set that the code says should be Redis or a database in production.

**Start.** Zoom posts a body with two fields, `event` and `payload`. The handler turns `payload.object.id` into a string and finds it in the Set. The event is `meeting.started`, so it logs the title found at `payload.object.topic`.

**Arrivals and departures.** For `meeting.participant_joined` and `meeting.participant_left`, the person's name is read from `payload.object.participant.user_name`. Comments in the code reserve these two branches for tracking and updating attendance.

**An unrelated event.** Meanwhile an event arrives for a different meeting in the account. Its ID is missing from `trackedMeetings`, so the handler ignores it and answers HTTP 200. The code marks this filter as critical.

**End.** On `meeting.ended` the server cleans up by removing the ID:

```javascript
case 'meeting.ended':
  console.log(`🏁 Meeting ended: ${payload.object.topic}`);
  // Handle meeting end, cleanup
  trackedMeetings.delete(meetingId);
  break;
```

From then on the meeting counts as untracked, and any later event carrying its ID is skipped in the same way.